**Where the project and workspace IDs go in Claude Desktop on 3P**

Pointing Claude Desktop on 3P at a Claude workspace billed through Google Cloud takes a provider choice and two identifiers. The provider is **Claude Models on Google Cloud (Anthropic managed)**, selected under **Inference provider**, and the identifiers go in **Google Cloud project ID** and **Claude workspace ID**. An authentication method (in-app Google sign-in, gcloud sign-in, a credentials file or a helper script) must already be set up on the device. Devices need version 19.9903.0 or later, and in-app sign-in raises that to 19.28495.1. All three fields are in the **Connection** section of the window at **Developer > Configure Third-Party Inference…**.